**Q: I want to validate IDs coming out of `anthropic_beta_external_storages`. Every External Storage ID begins with `estrg_`, so a prefix check is enough, isn't it?**

Not in every case. In the Anthropic Terraform provider's `anthropic_beta_external_storages` data source, an item's `id` does start with `estrg_` as a rule, but there is one exception. Through Claude Platform on AWS, storage whose `provider_config.type` is `aws` has its bucket ARN as its ID instead:

```
arn:<partition>:s3:::<bucket_name>
```

Here `<partition>` is the partition of the bucket's region, and `<bucket_name>` is the name of the bucket. A check that accepts only the `estrg_` prefix would reject those IDs, so accept the ARN form too if you work through Claude Platform on AWS.